"Where do I get the secret that my code sends?" asks a developer building a restaurant-scheduling assistant. He knows that applications calling Anthropic's hosted agent service present a key, but his company runs the service on its own cloud account, and he can't tell what the equivalent is.

In self-hosted Claude Managed Agents, the equivalent is the server API key, and setup generates it. The key authenticates requests to your server, and it plays the role that a Claude API key plays with the Managed Agents service as Anthropic hosts it. The scheduling app holds this key, as do the `ant` CLI and the admin CLI.

A Claude API key can still appear in the deployment in a different role. It can be the inference credential, which the server holds for its own model calls.